`web_fetch_tool_result_error` is the content type that the Claude API places in a `web_fetch_tool_result` block when the web fetch tool fails. Its `error_code` field names the problem. The HTTP response still has status 200 (success), because the failure is reported in the response body. The error result is passed to Claude and the turn continues.

```json
{
  "type": "web_fetch_tool_result",
  "tool_use_id": "srvtoolu_a93jad",
  "content": {
    "type": "web_fetch_tool_result_error",
    "error_code": "url_not_accessible"
  }
}
```